**Which missing item stopped the invoice check?**

An accountant's weekly invoice check has stopped, and her contractor, Dev, suspects that a colleague removed something it depends on. He was about to compare every dependency by hand.

The check is a scheduled Claude Managed Agents deployment (beta), a configured agent that runs on a cron schedule. If a scheduled run fails because something it references no longer exists and the deployment auto-pauses, `paused_reason.error.type` on the deployment object names what is gone:

| `error.type` | What no longer exists |
|---|---|
| `environment_not_found_error` | the deployment's environment |
| `vault_not_found_error` | a vault it references |
| `file_not_found_error` | a file resource it references |
| `skill_not_found_error` | a skill referenced by its agent |
| `session_resource_not_found_error` | a referenced resource whose kind was not reported |

Dev finds `file_not_found_error`, so he looks at the `file` entries in `resources`. With `session_resource_not_found_error` he would not have learned the kind of resource.